Before a project review, Kenji has a complicated question about months of his team's experiments. A general-purpose answer will not help, because he needs something based on his own records that he can trace back when colleagues ask where it came from.

His team keeps its data in Benchling, so the Benchling connector for Claude fits the need. With it, users ask complex questions about their research and get back structured, traceable answers drawn from their own Benchling data. Kenji would put his question in Claude, and the answer would rest on what his team has stored in Benchling. The connector's marketplace listing also claims that these answers come "with the domain depth that general AI tools can't match." Using the connector requires AI Chat to be enabled in the Benchling account.